**Q: I assumed context length doesn't matter for RAG, since retrieval already narrows things down to the relevant bits. Am I wrong?**

It does matter. In retrieval augmented generation (RAG), documents pulled from your knowledge base are handed to the model so that it can answer from them, and the context window is the amount of text the model can take in at once. Its size directly determines how much retrieved information can be used. A larger context window lets the model make better use of what was retrieved, which improves performance. Both the reference answer and the generated answer agreed on this point in the evaluation of the Claude Cookbook RAG guide, published July 2, 2024.